Riders asking a bike-share operator's route helper for a scenic loop stare at an empty box, then get five paragraphs at once. The developer wants to fix the phone app without touching the older service that archives each answer.

The pause is the default behavior of a Claude Managed Agents stream: assistant text is held until the model request that produced it finishes, and is then emitted as a buffered `agent.message` event. Live previews remove the wait by delivering text incrementally while the model is still generating.

Previews are opt-in per stream connection. The phone app adds `event_deltas[]=agent.message` to its stream request, and the archiver's connection stays unchanged. The buffered `agent.message` remains the authoritative record, so a client that ignores preview events still receives a complete, correct stream. The app shows preview text temporarily and swaps in the buffered message when it arrives.